`ui.domain`, set as `_meta.ui.domain` on an MCP App's resource, isn't available when the connector is a local stdio server. Claude expects a value built from a hash of the connector URL, and local connectors have no URL to hash, so validation fails. There are two fixes: remove the field, or deploy the server as a remote connector in order to use `ui.domain`.